An expanded alliance reaching both client work and the firm's own operations had recently been announced between Anthropic and a large professional services firm, according to a customer Q&A that Anthropic published about the firm's use of Claude Code. The firm is PricewaterhouseCoopers (PwC), which operates globally and provides audit, tax and consulting services to businesses and organizations around the world.